To switch off Claude's memory outside Code, an admin whose organization runs Claude Desktop's inference through its own configured provider needs version 19.9903.0 or later of Claude Desktop on third-party (3P). On those versions, the control is the `disabledBuiltinTools` setting, and the value to put in it is `mcp__memory`. Anthropic described this method in a changelog post dated Dec 10, 2026.